**The macOS Video SDK skill in the Zoom plugin for Claude**

The anthropics/knowledge-work-plugins repository on GitHub contains a partner-built Zoom plugin, a Claude plugin for planning, building and debugging Zoom integrations. Among its files is `skills/video-sdk/macos/macos.md`, titled "macOS Video SDK Overview". It is a platform skill, meaning guidance for using Zoom's Video SDK on one platform, here the Mac desktop.

The skill states three purposes. It supports building custom video experiences for the macOS desktop, it deals with the richer device, windowing and render scenarios found on a desktop, and it addresses fitting session controls into native app architectures.

Three things have to be in place before work begins. A developer needs a macOS app set up in Xcode with the SDK frameworks, a backend service that provides tokens, and audio, video and screen permissions together with entitlement checks.

The skill then lays out its primary implementation path in five steps. The first belongs to the backend, which issues a short-lived Video SDK token. The other four belong to the macOS app. It initializes the SDK along with the event/delegate bridge. It joins the session and activates media controls. It maps participant and media events to desktop windows and views. Finally, it handles leaving, shutdown and resource cleanup safely.

The prerequisites and the path line up in places. The token backend service is the component that acts in step one, and the Xcode app with its SDK frameworks is what initializes the SDK in step two. The windowing theme among the skill's purposes returns in step four, where events are connected to windows and views.